**`settingSources` in the Claude Agent SDK for TypeScript**

`settingSources` arrived in version 0.1.0 of the Claude Agent SDK for TypeScript as the field that specifies which filesystem settings locations to load. Its values were `"user"`, `"project"` and `"local"`:

```ts
settingSources: ["user", "project", "local"]
```

The field came with a change of default. As of 0.1.0, settings files (`settings.json`, `CLAUDE.md`), slash commands and subagents were no longer loaded automatically. Fine-grained control over loading improved isolation for CI/CD, testing and production deployments.